Pricing and Cost Optimization, two pages in Anthropic's documentation, divide the work of sizing Claude API costs. Pricing supplies the per-model rates and multipliers. Cost Optimization supplies the current measured savings expectations and the recommendation for which model to start with. Both should be fetched before any figure is written down, and a cost report should record which pages were fetched and when, citing the page beside each number taken from it. Rates or figures recalled from memory are not a reliable source for any Claude model.